The `computer_toolset_20260801` toolset provides computer use for Claude Haiku 5.5. Messages API code that declared `computer_20250124` for an earlier Haiku model swaps that tool for the toolset as part of migrating. Amazon Bedrock offers one extra choice, since `computer_20251124` also works there with Claude Haiku 5.5. The step applies to every starting Haiku model, but only to code that uses computer use.